Selecting fewer agents is the action an administrator can take to control what risk detection spends in self-hosted Claude Managed Agents. Risk detection reviews agent sessions, and each review is a call to Claude Haiku 5.5 that the server's inference provider bills. Narrowing the set of agents to review is a way to hold those charges down. It sits alongside a second control, a daily spend limit that stops checks at $2,000 USD at list prices.